# Decision guide: does this group deserve a TRES Finance rollup rule?

A rollup rule in TRES Finance turns repetitive sub-transactions into one aggregated entry per interval. When discovery returns a group, the tres-rollup-rules skill in the TRES Finance plugin for Claude Code gives Claude several points to check.

**Is the group already covered?** If an Active or Pending rule exists for the same (account, assetKey, direction) tuple, skip it so that coverage is not duplicated. If the only matching rule is Disabled, disregard that rule, since Disabled rules are superseded versions with no live coverage.

**Is it large enough?** By the skill's estimate, a group with fewer than about 50 sub-transactions is rarely worth a rule.

**Is it an asset class or an asset key?** Users tend to think in classes, such as all their USDC, whereas a rule targets one key. Grouping by `asset__asset_class__symbol` is allowed for prioritizing, but each promising class must then be broken into concrete keys, with one rule proposed per (wallet, assetKey, platform, direction). Sibling keys on the same wallet appear in the report, so the covered and uncovered variants are visible.

**How does it split by method?** For each significant group, run `subTransaction` with `belongsTo_In`, `asset_In`, `balanceFactor` and `excludeRollups: true`, set `groupBy: ["tx__method_id"]`, and aggregate the COUNT of `id` with the AVG and MAX of `amount`.

**Is a `subtxType` rule intended?** Only in that case is it useful to repeat the query with `groupBy: ["type"]` to see whether one sub-transaction type dominates. This repeat is optional.

**What naming pattern applies?** The names of existing rules, studied during the inventory, show the organization's convention.